**Does the Shopify peak webinar cover resilience testing and deploy freezes?**

Both appear among the listed topics of "Engineers, agents, and Black Friday: what Shopify learned at peak," the December 3, 2026 webinar with Farhan Thawar, Shopify's VP and Head of Engineering. One topic is deliberate failure, worded as "How to break your systems on purpose, months before your customers can." Another concerns the deploy freeze, a period when releases to production are held back. The webinar lists how to keep engineers and agents merging through such a freeze without putting the peak at risk, the peak being the Black Friday weekend.